`messages.stream()` paired with `get_final_message()` is the Anthropic Python SDK pattern for a long Claude generation with no event handling. The `with` block opens the stream, `get_final_message()` returns the complete `Message`, and the last line prints the first block whose type is `text`.

```python
client = anthropic.Anthropic()

with client.messages.stream(
    max_tokens=128000,
    messages=[{"role": "user", "content": "Write a detailed analysis..."}],
    model="claude-sonnet-5",
) as stream:
    message = stream.get_final_message()

print(next(block.text for block in message.content if block.type == "text"))
```